**Previewing a local server when the built-in browser is off**

A developer can still view a local development server in the Preview pane of Claude Desktop's Code tab after a Claude Enterprise organization applies the HIPAA configuration, the setting that covers local Claude Code and Cowork under Anthropic's Business Associate Agreement (BAA). The built-in browser in Cowork and the Code tab is otherwise off. The configuration also removes letting Claude control the screen (computer use), capturing screenshots into Cowork, and Developer mode in Claude Desktop, and no setting restores them.